`/scaffold` is a slash command in the Pixeltable plugin from the Claude marketplace. It generates a new Pixeltable project from a template. The templates cover knowledge bases, chat agents, audio transcription, video search, and more. A user creates a project by typing the command:

```
/scaffold
```

The plugin has one other slash command, `/add-provider`.